On the Anthropic Terraform provider's `anthropic_beta_deployment` resource, `agent.agent.version` is also the way to track an agent as it gains new versions: set it to the agent's own `version`. Omitting it does not have that effect, because the latest version is then pinned only when the deployment is created or when `id` changes. The configuration below omits `version` and so does not follow new versions.

```terraform
agent = { agent = { id = "agent_011CZkYpogX7uDKUyvBTophP" } }
```